**"Not uploading this working tree" in Claude Code**

This refusal appears when Claude Code is about to upload your local repository, either for a cloud session or for an ultrareview (the cloud review run by `/code-review ultra`) of a branch. It means the upload can't follow a git setting that decides which attribute rules apply to your files: `core.ignoreCase`, `core.attributesFile` or `attr.tree`. Nothing is uploaded. The refusal exists because a missed rule could send a file that git transforms before storing, such as one a clean filter encrypts, to the cloud exactly as it sits on disk.